A florist's developer has a function in her backend that reports open delivery slots, and she has been pasting its output into each conversation by hand. She wants the agent to ask for slots itself.

Claude Managed Agents (beta) supports this with a custom tool, an entry in the same `tools` array as the toolset. It has `"type": "custom"`, a `name`, a `description` and an `input_schema`. In Python, with `tools` as her existing list:

```python
tools.append({
    "type": "custom",
    "name": "check_delivery_slots",
    "description": "List open delivery slots for one date.",
    "input_schema": {
        "type": "object",
        "properties": {
            "date": {"type": "string", "description": "The requested date"},
        },
        "required": ["date"],
    },
})
```

Her application runs the tool, so the safeguards are hers to write. It must validate the input of every call and limit what the tool can touch, here to the slot calendar alone.